**Can Claude send a recurring summary of linked financial accounts?**

A Friday spending recap drawn from accounts you linked to Claude cannot be set up as a scheduled task. Recurring runs can summarize Slack messages, compile Google Drive data, or track industry news, yet they have no access to the accounts linked through Personal Finance. Anyone planning recurring work on a paid Claude plan should leave those accounts out of the task's design, since Personal Finance is one of the stated limits on what scheduled tasks can use.